**Q: On my work Mac, Claude used to open Terminal panel tabs and type commands in them during local Code sessions. Now it only reads them. Did I turn something off?**

Your organization's configuration is the likely cause. In third-party deployments, Claude Desktop v4.23118.0 (2026-11-05) changed local Code sessions on macOS and Linux. The change applies where the configuration sets `allowedWorkspaceFolders`, or leaves `coworkEgressAllowedHosts` unset or without `*`. In those cases, Claude can still read Terminal panel tabs but no longer opens them or types in them. Your own use of the Terminal panel is unchanged.